A first call to the Claude API needs two things in place: a Claude Console account and a credential. The account is created by signing up at https://platform.claude.com/. The credential can be either a sign-in through `ant`, Anthropic's command-line tool, or an API key. Once both exist, the request itself can go out in any of three ways: with cURL, with the `ant` CLI, or from a short program that uses an Anthropic SDK.